A nonprofit's finance director is uneasy. The organization just adopted a usage-based Claude Enterprise plan, where every token used in Chat, Claude Code, or Cowork is billed at standard API rates on top of the seat fee, and the plan has no built-in usage cap. Her stopgap is a weekly email asking staff to go easy.

Spend limits are the proper control. On usage-based Claude Enterprise plans, admins can set them at two levels: for the organization as a whole and for individual users. She can ask the Claude admin for an organization-level limit that matches the budget, and for user-level limits on particular people where that helps manage costs. These limits are how an organization gets cost predictability on a plan that bills for actual consumption.